Connect tokens and setup tokens share the same pair of Compliance API activities, so one set of alert rules covers both kinds on a Claude Enterprise MCP tunnel. Creation of either token shows up as `tunnel_token_minted`, and revocation shows up as `tunnel_token_revoked`. Archiving a tunnel is a third change that should raise an alert, and its activity name is `tunnel_archived`. These records depend on the Compliance API being turned on.